**Code review: a Python progress tracker for Managed Agents workflow runs**

This handler reads Claude Managed Agents (beta) session events, parsed from JSON into dicts. It tracks workflow runs, the executions of programs that an agent writes to run many agents.

```python
def handle(event):
    if event["type"] == "workflow_run.created":
        for p in event["phases"]:
            phase_names[p["id"]] = p["name"]
    elif event["type"] == "workflow_run.phase_started":
        print(phase_names[event["workflow_run_phase_id"]])
    elif event["type"] == "session.thread_created":
        thread_counts[event["workflow_run_id"]] += 1
    elif event["type"] == "workflow_run.status_ended":
        assert event["result"]["type"] in ("completed", "stopped", "error")
```

**Phase table.** This part is right. `workflow_run.created` is a run's first event, and each entry in `phases` has an `id` (`wrph_...`), a `name`, and a `description` that can be `null`.

**Phase lookup.** The API doesn't guarantee that `workflow_run_phase_id` is one of those IDs, so the lookup can raise `KeyError`. Add a fallback:

```python
pid = event["workflow_run_phase_id"]
print(phase_names.get(pid, pid))
```

**Thread grouping.** `workflow_run_id` is the right key, because a run's threads and their `session.thread_created` events carry it. Threads outside any run have it set to `null`, which parses to `None`. Skip those before counting.

**Result handling.** Remove the assertion, since an unrecognized `result.type` means that the run ended some other way. An error result has the shape `{"type": "error", "error": {"type": "timeout_error", "message": "..."}}`. Its `message` is safe to log, and an unknown `error.type` still counts as an error:

```python
result = event["result"]
if result["type"] == "error":
    print(result["error"]["type"], result["error"]["message"])
else:
    print("run ended:", result["type"])
```

**Proposed follow-up.** The author wants one tile per `agent_name`, labeled with its phase. Threads of one run can share an `agent_name`, so key the tiles by `session_thread_id`. No event or field ties a thread to a phase, so show progress from phase events alone.